# Explaining cost variances: people costs and operating expenses

Payroll and general operating expenses each receive a dedicated method in the `variance-analysis` skill of Anthropic's finance plugin, published in the anthropics/knowledge-work-plugins repository.

For payroll and people costs, total compensation variance is actual compensation minus budget compensation, and the skill splits it into five parts. Two have formulas, where HC stands for headcount:

```
1. Headcount variance    = (Actual HC - Budget HC) x Budget Avg Comp
2. Rate variance         = (Actual Avg Comp - Budget Avg Comp) x Budget HC
```

The other three are described in words. Mix variance comes from shifts in the level or department makeup of staff. Timing variance is the partial-period effect of hiring earlier or later than planned. Attrition impact is the saving from unplanned departures, which backfill costs partially offset.

Operating expenses that cannot be analyzed by price and volume are handled by spend category. Salaries, benefits, payroll taxes and recruiting count as headcount-driven costs. Hosting, transaction fees, commissions and shipping are volume-driven. Travel, events, professional services and marketing programs are discretionary. Rent, insurance, software licenses and subscriptions are contractual or fixed. Severance, legal settlements, write-offs and project costs are one-time or non-recurring. The sixth category, timing or phasing, captures spend that moved between periods relative to plan.

Not every cost variance requires this work. The skill uses materiality thresholds to select which ones need investigation, and it advises sizing the dollar threshold to the organization. For income statement items, it gives 0.5%-1% of revenue as common practice.